A high school chemistry teacher has been through two rounds of testing her lab-handout instructions with Claude. She wants to compare the first round's handouts with the second's and needs to know where they were saved.

The skill-creator skill in Anthropic's claude-plugins-official repository puts test results in `<skill-name>-workspace/`, a directory that sits as a sibling to the skill directory. If her skill were named `lab-handouts`, the results would be in `lab-handouts-workspace/` next to it.

Inside the workspace, results are organized by iteration: `iteration-1/`, `iteration-2/` and so on. Within each iteration, every test case gets its own directory, such as `eval-0/` and `eval-1/`. Claude is told not to create all of this upfront but to make directories as it goes, so she should not expect an `iteration-3/` folder before a third round begins.